**Dashboards and prompts inherited from Claude Fable 5.1**

Cost and latency numbers collected on Claude Fable 5.1 describe that model, and system prompts, skills and other instructions written for earlier models were designed around those models. A migration to Claude Fable 5.2 revisits both. Check the inherited instructions, measure cost and latency again for a new baseline, and repeat the effort sweep, meaning a run of your own evals across effort levels, on `claude-fable-5-2`.